**Design note: automatic resuming across SDK languages and platforms**

A team with services in several languages wants long Claude responses to finish without custom resume loops. Resumable Messages, a beta feature, pauses a long turn with a resumption token so that Claude continues in a later request instead of starting over. The Anthropic SDKs can send those later requests automatically.

Each service passes a helper when it creates its client, along with a cap on resuming requests per turn. The helper applies to requests made through the beta messages interface.

| Language | Helper | Beta messages interface |
|---|---|---|
| Python | `BetaAutoResumeMiddleware` | `client.beta.messages` |
| TypeScript | `betaAutoResumeMiddleware()` | `client.beta.messages` |
| C# | `BetaAutoResumeHandler` | `client.Beta.Messages` |
| Go | `betaresumption.WithResumes()` | `client.Beta.Messages` |
| Java | `BetaAutoResumeInterceptor` | `client.beta().messages()` |
| Rust | `beta_max_resumes()` | `client.beta().messages()` |

In PHP, the beta messages interface is `$client->beta->messages`.

For these requests, the SDK turns the feature on, attaches the beta header, and hands the caller a single response built from the output of every request. Streaming consumers do not see pre-pause output a second time.

The feature is offered in beta on the Claude API, Claude Platform on AWS, Microsoft Foundry, Claude Models on Google Cloud in both the Anthropic managed and Google managed forms, Amazon Bedrock, and Amazon Bedrock (bedrock-runtime). Neither Bedrock option offers it in AWS GovCloud, and bedrock-runtime supports it through InvokeModel but not through Converse.